# Postmortem: a weather widget that waited for the words "I'll help you"

**What happened.** A travel app calls Claude Opus 5.6 through the Messages API with a custom `get_weather` tool and `tool_choice` left at `auto`, the setting in which Claude decides whether to call a tool. The widget showed a loading state whenever the reply began with "I'll help you". During testing, replies had looked like this:

```json
{
  "role": "assistant",
  "content": [
    {
      "type": "text",
      "text": "I'll help you check the current weather and time in San Francisco."
    },
    {
      "type": "tool_use",
      "id": "toolu_01A09q90qw90lq917835lq9",
      "name": "get_weather",
      "input": { "location": "San Francisco, CA" }
    }
  ]
}
```

In production, some calls arrived with other wording, and some replies contained no call.

**Cause one.** The opening `text` block is commentary for people. It tells users what Claude is doing and keeps the exchange conversational, but its phrasing and approach vary. Code should treat it as ordinary assistant-generated text and rely on no particular format.

**Cause two.** Each `user` message ended with `Use the get_weather tool in your response.` The team read that as a guarantee. Under `auto`, naming a tool steers Claude Opus 5.6 toward it, and the model might still answer directly.

**Fixes.**

1. The widget now looks for a `tool_use` block and handles a reply without one as a direct answer.
2. When a block is present, the server runs the tool and sends the output as a `tool_result` block in the next request, because a Messages API tool exchange spans requests.
3. The commentary is displayed as written. Its style and content are guided through the system prompt and `<examples>` in the prompt.